**My company already uses the Claude API directly. If we add Claude Models on Google Cloud (Anthropic managed), will our workspaces and uploaded files show up there?**

They won't. First-time setup creates a new Anthropic organization, and it is separate from any organization that your company already has. Your workspaces aren't copied over, and neither are your Claude Console settings. Resources that you created earlier remain where they are: files, skills, batches and Managed Agents resources all stay in the old organization. In practice, code that relies on an uploaded file or an existing skill needs that resource set up in the new organization. The workspace ID that you give the client, a value starting with `wrkspc_`, should likewise come from the new organization, under Settings > Workspaces in the Claude Console.